**Checking a telemetry destination's last error after upgrading the PHP SDK**

To see the last error of a beta telemetry destination, when it happened, or when delivery last succeeded, PHP code on version 1.22.0 (2026-12-16) or later of the Anthropic PHP SDK looks one level deeper than it used to. The fields `last_error`, `last_error_at` and `last_success_at` moved from directly under `delivery_health` to `delivery_health.traces`. Code that reads the identifier returned after a delete also needs an update, because the API's response replaced `id` with `telemetry_destination_id`.